**Running isolated or parallel tasks in Claude Code**

Work that should proceed in parallel, or in a separate context window, can be handed to a subagent in Claude Code. Either the user or Claude can invoke one. A subagent gets a dedicated system prompt and tool access, and a model of its own is optional. To define it, add a Markdown file whose frontmatter has `name` and `description` to `.claude/agents/`.